**We've been streaming structured output with `messages.parse(..., stream=True)` for ages. Why would the `anthropic` Python SDK 1.x take that away?**

That call never actually streamed, even on 0.x. Version 1.x drops the `stream` argument from both `messages.parse()` and `beta.messages.parse()`. The fix depends on the value you were passing.

For `parse(..., stream=False)`, delete the argument and leave the rest of the call alone. For `parse(..., stream=True)`, switch to the `messages.stream()` helper, which supports the same structured-output types as `parse()`. A Pydantic model such as `Order` carries over unchanged:

```python
# 0.x
result = client.messages.parse(..., output_format=Order, stream=True)

# 1.x
with client.messages.stream(..., output_format=Order) as stream:
    message = stream.get_final_message()
```

The parsed object is available as `message.parsed_output`, once you have checked that `message.stop_reason` is `"end_turn"`.